**Where can a Claude Code plugin marketplace actually live? Does it have to be a GitHub repo?**

GitHub is one of six options. In Claude Code's `extraKnownMarketplaces` setting, which registers marketplaces by name, each entry's `source` object takes one of these types:

- `github`: a GitHub repository, with `repo`
- `git`: a git repository, with `url`
- `url`: a direct URL to a `marketplace.json` file, with `url`
- `file`: a local path to a `marketplace.json` file, with `path`
- `directory`: a local filesystem path, with `path`
- `settings`: an inline marketplace written in the settings file itself, with `name` and `plugins`

The type name goes in the inner `source` field, next to the fields listed for it, as in `{"source": "github", "repo": "acme-corp/claude-plugins"}`.